**Q: Claude Approvals is showing "Default branch policy file cannot be used". Would getting another teammate to approve clear it?**

Another approval isn't the remedy here. That title, along with **This change breaks a policy file**, means the policy needs a fix, and the **Claude Approvals** check is kept from passing until the policy file is repaired. The first title points at the policy file on the default branch, and the second points at the change in the pull request.

The policy file, `.claude/approvals.yml`, is what Approvals follows to report who has to approve. If you need help repairing it, see who last changed it on the default branch to find its maintainer.